**I assumed only Atlassian's engineers use Claude Code internally. Right?**

Engineers use it heavily, but they are not the only ones who have. Anthropic's Atlassian case study says Claude Code is used heavily across Atlassian's engineering organization, and that a recent pilot extended it to non-technical teams. In that pilot, product managers and designers used Claude Code to prototype, to commit small code changes and to build custom internal apps. The non-technical use was described as a pilot.